**`response.usage.output_tokens` as the base of a per-task total (Python)**

`response.usage.output_tokens` reports the text, thinking and tool-call tokens generated for one Claude Messages API request. For sizing a task budget (the beta advisory token allowance for an agentic loop), one reading is not enough. Add the value across every request in the loop, then add the tokens of the tool results appended between requests. Measure without `task_budget` set:

```python
client = anthropic.Anthropic()

response = client.messages.create(
    model="claude-opus-5-6",
    max_tokens=4096,
    messages=[
        {"role": "user", "content": "Review the codebase and propose a refactor plan."}
    ],
)
print(response.usage.output_tokens)
```